**`"available"`: the default installation preference**

`"available"` is the default value of `installationPreference`, the field in `.claude-plugin/plugin.json` that governs how a plugin in the system-wide `org-plugins/` directory of Claude Desktop on 3P gets installed. Under this value, nothing installs automatically. After a relaunch of Claude Desktop, the plugin appears on the **Plugins** page, and each user chooses whether to install it. Writing the value explicitly has the same effect as leaving the default in place:

```json
"installationPreference": "available"
```